**Questions and answers on "Give Claude more"**

*Where does the phrase come from?*
It is a heading on Anthropic's Claude product overview page at claude.com/product/overview. The line beneath it reads "Hand Claude a task, not just a question," followed by an invitation to tackle routines, tangled ideas and big projects.

*What kinds of work does Anthropic list?*
There are three. "Take tasks off your desk" means having Claude mine data, gather information or write a first draft. "Turn ideas into something real" means bringing a half-formed idea and receiving a polished deck, working prototype, financial model or editable draft. "Extend what you can do" means using Claude to build on ideas, clarify problems, uncover insights and expand logic, and to reach work that the user couldn't get to before.

*What does a handed-off task look like?*
One use case for product teams is titled "Keep up with meetings all day." Claude reads the transcript of each meeting and puts the action items and their owners on a single list. It posts that list for the team in Slack and follows up on anything still open before the next meeting on Google Calendar.

*What steps does that demo show?*
The illustration, labelled "Opus High," has Claude separate decisions from action items first. It then checks the week's meetings in Google Calendar, finds the next team sync on Thursday, and posts the running list to #product-team.